**How long to allow for a bulk job**

Tomás, a research assistant at a university, submits 20,000 survey answers for Claude to categorize on Monday afternoon. He promised his supervisor the results within the hour, and he also wonders whether he must send a second command to get the work going.

He is using the Message Batches API, which handles many Messages API requests at once through `POST /v1/messages/batches` (the beta Create a Message Batch endpoint). No second command is needed: a Message Batch begins processing immediately once it is created. The one-hour promise is the problem, because batches can take up to 24 hours to complete. Tomás should tell his supervisor to expect the categorized answers by Tuesday afternoon, and he should count the 24 hours from the moment he created the batch.